**Context budget question: what do subagents, hooks and code intelligence cost in Claude Code?**

Subagents load when spawned, and their cost is isolated from the main session. Each starts with a fresh context plus any specified skills, except a fork, which gets the parent conversation.

Hooks run externally when their lifecycle event triggers them. They cost zero context unless the hook returns output, meaning additional context for Claude.

Code intelligence connects Claude to a language server for symbol-level navigation and live type errors. It loads diagnostics after file edits and symbol locations when Claude looks them up. The cost is low, and it reduces file reads elsewhere.